A freelance programmer is writing an assistant for a garden centre. His first version reads only the first function request in Claude's reply and formats the answer by hand, so any further request in that reply would go unanswered.

For tool use with Claude on Amazon Bedrock, the Python helper `run_tools()` from Claude Academy's Amazon Bedrock course shows the pattern to copy. It processes all the tool use requests in Claude's response and creates properly formatted tool result parts, one for each request. Every part carries the tool use ID that matches its request, the tool's actual output, and a status of success or error.

The helper takes `parts`, the parts of Claude's response, and its return value goes straight into a user message:

```python
add_user_message(messages, run_tools(parts))
```

Both `run_tools()` and `add_user_message()` are helper functions from that course.